**FSIG gives no legal, regulatory or commercial advice**

The Financial Services Interest Group (FSIG) in the Model Context Protocol (MCP) community neither provides nor coordinates legal, regulatory or commercial advice. Its out-of-scope list under this heading names legal interpretation, regulatory policy positions, procurement, commercial terms, and engagement with regulators or industry bodies on their behalf.